**Why the Box client secret is not saved in the Enterprise Admin Console**

An admin adding Box to Claude Desktop on third-party inference cannot keep the Box client secret in the Enterprise Admin Console, because the console holds client secrets for Google Desktop-app clients only. The secret is still needed: a Box admin has to create an OAuth client for Box's MCP server, and Box's token endpoint asks for that client's secret. Each device therefore provides it locally, through a client secret helper script.